**Q: Backend is done processing, but the Zoom RTMS stream stays open until a stop event arrives from outside. Can I close it myself?**

You can, with the graceful-close control message `STREAM_CLOSE_REQ`. The RTMS troubleshooting guide in the partner-built Zoom plugin of Anthropic's knowledge-work-plugins repository says to send it on the signaling socket, using `msg_type: 21` and the stream's `rtms_stream_id`:

```javascript
signalingWs.send(JSON.stringify({
  msg_type: 21, // STREAM_CLOSE_REQ
  rtms_stream_id: streamId
}));
```

When `STREAM_CLOSE_RESP` comes back, treat it as the acknowledgement and then continue with your local cleanup. Your app no longer has to wait for external stop events before the stream closes.